Priya runs IT for a logistics company and keeps a short list of models that her engineers may use in Claude Code. Two gaps bothered her: people who left the model on Default were not held to the list, and anyone could extend the list in their own settings.

Claude Code 2.1.175, released June 12, 2026, added a managed setting for this, `enforceAvailableModels`. Her list lives in `availableModels`, the model allowlist. With `enforceAvailableModels` enabled, that allowlist also covers the Default model: if Default would resolve to a model outside the list, Claude Code falls back to the first allowed model. Enabling it also stops user settings and project settings from widening a managed `availableModels` list.

Priya enables `enforceAvailableModels` in managed settings and puts the model she wants as the fallback first in `availableModels`. Engineers check their installed version with `claude --version`.